**I'm new to the Compliance API and want to report who our people can share Claude chats with. Is there one field for it?**

There are four booleans, all returned by GET `/v1/compliance/organizations/{organization_id}/settings`, the endpoint for an organization's effective (enforced) settings.

`claude_ai_chat_sharing_enabled`, labeled "Share chats", says whether members can share chats. `claude_ai_chat_org_sharing_enabled`, labeled "Share chats with everyone in your organization", covers sharing a chat organization-wide, although another restriction can still prevent that. `claude_ai_chat_external_sharing_enabled` covers sharing with people outside the organization. `claude_ai_integration_sharing_enabled`, labeled "Share chats that use connectors", says whether chats involving connectors can be shared.

Limits that come from a member's role are not reflected in these values.